**Q: Our most popular skill shows "0" for `estimated_overage_spend`. I thought this field was what we're billed for the skill?**

It isn't a billing number, and it covers overage only. On the Claude API's Get Skill Usage endpoint (`GET /v1/organizations/analytics/skills`, Claude Enterprise plan, `read:analytics` scope), usage covered by included seat allowances bills nothing and allocates $0 to `estimated_overage_spend`. A heavily used skill can show "0" if its users stayed within their seat allowances.

Treat the figure as an estimate. Claude Code, Cowork and Office Agent spend uses request-level skill attribution, while claude.ai chat spend is approximated in proportion to skill-invoking messages. For a measure of usage value that counts seat-covered usage too, look at `attributed_list_price` on the same row.